**A start time that moved forward**

Rafael keeps snapshots of session data for a usage dashboard. One long-running Claude Code session now shows a later start time than it did in an older snapshot, and he suspects a time zone bug.

The value comes from `created_at` on a Claude Compliance API local session, as listed by `GET /v1/compliance/apps/sessions/local`. It is an RFC 3339 timestamp in UTC, and it marks the session's first *retained* inference call. Each session belongs to a child organization, and calls older than that organization's retention boundary are no longer reflected. When a session's activity spans the boundary, `created_at` is the timestamp of the earliest call still retained. That time is always strictly after the boundary and never the boundary itself.

Rafael's code should not assume that `created_at` stays fixed, and it should match sessions across snapshots by `id`.